`ANTHROPIC_BASE_URL` overrides the host that the `ant` CLI uses for the Claude API. When it names a proxy or gateway, three measures keep a privileged token from reaching it:

```sh
ant auth login --profile admin --admin --base-url https://api.anthropic.com
ant profile set base_url https://api.anthropic.com --profile admin
env -u ANTHROPIC_BASE_URL ant --profile admin models list
```

The first line (`--admin` needs `ant` 1.39.0 or later) keeps the login off the proxy. The second is needed because an existing profile keeps the base URL of its first login. The third shows the prefix that should start each command on that profile.